Eight is the maximum number of repositories that can be grouped together for scanning in Claude Security, and they may be hosted on GitHub or another Git provider. For any of them, a branch, a folder scope, and excluded folders can be set, though none is required. The grouping is called a Project, and both access control and billing are organized around it. Users of this beta Claude Enterprise feature make one with the "New project" button, reached at claude.ai/security or through the Security icon in claude.ai's left sidebar.